# How to share a local stdio MCP server with your team in Claude Code

Use these steps when a Model Context Protocol (MCP) server's instructions give an `npx`, `uvx`, or binary launch command. Such a command means the server runs as a local stdio process.

**1. Add it at project scope.** Without a scope flag, `claude mcp add` writes to local scope, so include `--scope project`:

```bash
claude mcp add --scope project <name> --env <KEY>=<value> -- npx -y <MCP_SERVER_PACKAGE>
```

Place `--env` between the server name and `--`. Everything after `--` belongs to the launch command, so `-y` reaches `npx` and isn't parsed as a Claude Code option. As an alternative, write the entry under `mcpServers` in `.mcp.json` at the project root and commit the file.

**2. Read the output.** An `Added ...` line means the configuration was written. If you see `was not saved` or `may not have been saved`, there was a problem writing it. Run `claude mcp get <name>` to learn whether Claude Code connected.

**3. Approve the server.** Someone who hasn't yet approved a server from `.mcp.json` sees ``⏸ Pending approval (run `claude` here and approve when asked)``. They clear it by running `claude` in a terminal from the project folder and approving the server when asked.

**4. Undo a mistaken rejection.** The status `Rejected (see disabledMcpjsonServers in settings)` means a `disabledMcpjsonServers` entry rejects the server. A teammate who rejected it at the prompt runs `claude mcp reset-project-choices` from the project folder, then runs `claude` there and approves it. The reset covers their approvals of the project's servers as well as their rejections.